A community newsletter editor was writing a short item on new groups in the Model Context Protocol (MCP) project and needed to say when the group handling shared tooling and accounts began and who headed it. The changelog in the charter of the MCP Infrastructure Working Group recorded the initial draft on 2026-09-22, with David Soria Parra, Sambhav Kothari, and Den Delimarsky as Leads. The charter lists David Soria Parra and Den Delimarsky with Anthropic and Sambhav Kothari with Bloomberg, each with the term "Initial". The editor called the 2026-09-22 entry an initial draft and described the three as the initial Leads, noting that the group will record additional members and their participation levels as they join.